**Nested App Authentication in the Claude Office add-in**

Nested App Authentication is how the Claude for M365 add-in gets its Microsoft Graph access token: the Office host brokers the token directly into the add-in on the user's machine. The add-in then calls `graph.microsoft.com` itself, and the token never reaches `pivot.claude.ai` or any other Anthropic endpoint. The Microsoft Authentication Library (MSAL) caches the token in the browser's local storage. One exception applies: while a member is signed in to Claude for Outlook with an organization that manages the add-in from the Enterprise Admin Console, MSAL keeps new copies of the token only in memory.